**A colleague told me that /design is the command for importing our component library into Claude Design. Is that the right one?**

No, the command for pulling in your design system is a different one:

```
/design-sync
```

Anthropic's changelog entry of June 17, 2026 says to use `/design-sync` to pull in your design system, which Claude Design then keeps to across projects. The `/design` command your colleague mentioned does exist, but it serves another purpose: it lets you start from a Claude Code session. Both commands were presented in that update as ways of making it easier to move between design and code, along with handing a finished design to Claude Code.